**Q: Suppose a user's config still validates after my change to the Anthropic Terraform provider, but their plan output is different. What would a reviewer flag there?**

That falls under the class that the provider's REVIEW.md calls "the same configuration plans differently", and it counts as breaking. The file gives three kinds of example:

- **Forced replacement:** `RequiresReplace` added or its condition widened, or `ModifyPlan` requiring replacement.
- **An update, or a diff that never converges:** caused by a default added, changed or removed, by `Computed` dropped, or by changed normalization.
- **Different state from the same data:** `Read` turning the same API response into different state.

In each one the user's configuration is unchanged, yet the provider built from the pull request plans something that the released one did not.